**Worked example: interrupting a Managed Agents session with a workflow run open**

A developer uses Claude Managed Agents (beta) to summarize several hundred documents. The agent starts a dynamic workflow run, a job whose threads the server creates inside the session. Partway through, the developer interrupts the session, and the client process restarts soon after.

**The idle after the interrupt.** The interrupt pauses the run, and a paused run doesn't keep the session `running`, so `session.status_idle` arrives. A client that breaks on session idle would report success here, and it would be wrong twice over. The paused run is still open, so the work isn't finished, and an idle caused by the client's own request doesn't count as completion.

**Finding the run after the restart.** The restarted client has lost its run IDs, and no endpoint returns a list of runs. It lists the session's events with `types[]` set to `workflow_run.created` and `workflow_run.status_ended`, and finds one created run with no end event.

**Checking the run's state.** The client adds `workflow_run.status_running` and `workflow_run.status_idle` to the filter and reads the run's newest status event. Suppose it says running. That is consistent with the pause, because a run paused after an interrupt might still show as running, and `workflow_run.status_running` never promises that a thread is at work.

**Counting idles again.** The client sends a `user.message`. After an interrupt, only an idle that comes after the next `user.message` or `user.define_outcome` can count. The general rule for self-caused idles is similar: if a run ended since the last idle that counted, wait for the next one, and otherwise treat the idle like any other. The client stops at an `end_turn` idle with no run open.